**Making the MCP Inspector fail on servers that don't speak 2026-07-28**

Sometimes the useful result of a connection test is a loud failure: a developer wants the MCP Inspector to use protocol version `2026-07-28` and nothing else, and to stop if the server can't. One protocol era setting behaves this way, pinning that exact version and never dropping back to the older `initialize` path. Because the default is `legacy`, it has to be picked on purpose, by setting the server's `protocolEra` to `modern`.